When members of an organization can't start Claude Code cloud sessions at all, two organization-level configurations are worth checking. One of them blocks cloud session features in general, including the `/web-setup` command that links GitHub from the Claude Code CLI, and it is called Zero Data Retention. The other also prevents starting cloud sessions, and it is the use of customer-managed encryption keys, abbreviated CMEK.